Her evaluation scripts for a board-game rules assistant ran fine before lunch and now fail. The only thing the developer did in between was sign in to look at a message that Anthropic had flagged:

```bash
ant auth login --profile flagged-messages --scope flagged_messages:read
```

On Claude Platform, that command gets an organization admin a token for reading flagged messages through the beta Safety Cases API, part of the Compliance API. It also makes `flagged-messages` the active profile for every client on the computer. Because the token only reads flagged messages, any other request that uses it fails, which explains the scripts.

Once the reading is done, she signs out of the profile and switches back to her previous CLI profile:

```bash
ant auth logout --profile flagged-messages
```

Someone with no other profile runs `ant auth logout --all` instead.